Lecturers at a university finish the campus login in their browser, but Claude Desktop refuses the final step. Mei from central IT checks one laptop and learns that the app rejected the sign-in callback because of the host it was referred from.

Claude Desktop on 3P accepts the authorization URL's host as the referrer of the sign-in callback. To accept others, the `inferenceIdpOidc` object (since version 2.7032.0), which defines the organization's OpenID Connect identity provider, has the string attribute `additionalRedirectReferrerHosts`. It lists hostnames, separated by spaces, that are also accepted as the referrer.

Mei doesn't have to guess the value. When the app rejects the callback because of its referrer, the app log names the rejected host. She copies that hostname from the log into `additionalRedirectReferrerHosts`.